# Code review: a dispatcher that trusts `allowed_callers` too much

The change adds programmatic tool calling, the Claude API feature in which Claude's code calls client tools from a code execution container, to a Python service on `claude-opus-5-6`. The request declares code execution version `code_execution_20260521`, which meets the minimum of `code_execution_20260120`. The `query_database` tool sets `"allowed_callers": ["direct", "code_execution_20260120"]`, and this helper inspects each `tool_use` block as a dict:

```python
def describe_call(block):
    caller = block["caller"]
    if caller["type"] == "code_execution_20260521":
        return f"from code run {caller['tool_id']}"
    raise RuntimeError("unexpected caller")
```

**Comment 1: the comparison never matches.** Response blocks tag programmatic callers as `code_execution_20260120` even when the request declared `code_execution_20260521`.

**Comment 2: list one caller.** `allowed_callers` states which contexts can call a tool. Enabling both is permitted, but Claude gets clearer guidance from a single value. This tool is meant for scripts, so use `["code_execution_20260120"]`.

**Comment 3: keep a direct path anyway.** After that change, Claude Opus 5.6 is strongly guided to call the tool from code, but the API does not block a direct call. The field controls presentation to Claude and is validated against `tool_choice`. Handle a direct `tool_use` for any tool we define, and do not treat the field as a security boundary.

**Comment 4: cover both shapes.** Every `tool_use` block carries `caller`: either `{"type": "direct"}`, or `{"type": "code_execution_20260120", "tool_id": "srvtoolu_abc123"}` for a programmatic call.

```python
def describe_call(block):
    caller = block["caller"]
    if caller["type"] == "code_execution_20260120":
        return f"from code run {caller['tool_id']}"
    return "direct call"
```